**The `memory_version` response of Redact a Memory Version**

`"memory_version"` is the `type` of the object in the example 200 response of Redact a Memory Version, a beta endpoint of the Claude API on Amazon Bedrock. The object describes one entry in a memory's history. Its other fields are `id`, `content`, `content_sha256`, `content_size_bytes`, `created_at`, `created_by`, `memory_id`, `memory_store_id`, `operation`, `path`, `redacted_at`, and `redacted_by`.

```json
{
  "id": "memver_011CZkZBJq5dWxk9fVLNcPht",
  "content": null,
  "content_sha256": "ba7936d94c84d948a2232088f78228f175df6a8353b2d5bc9228eee5794a0024",
  "content_size_bytes": 28,
  "created_at": "2026-03-15T10:00:00Z",
  "created_by": {
    "session_id": "sesn_011CZkZAtmR3yMPDzynEDxu7",
    "session_thread_id": "sthr_011CZkZVWa6oJjw1rgXZpnBt",
    "tool_use_id": "sevt_011CZkZHLu7fYzm1hXNPeRjv",
    "type": "session_actor"
  },
  "memory_id": "mem_011CZkZ9X2dpNyB6YbtxvB6e",
  "memory_store_id": "memstore_01Wf3kQ8tZxB2mVr7HcJ4aNd",
  "operation": "created",
  "path": "/preferences/formatting.md",
  "redacted_at": null,
  "redacted_by": null,
  "type": "memory_version"
}
```